In its last two steps, `/claude-api preserved-thinking-migration` repairs code and documents the outcome. Fix handles each prefix edit, meaning a change to the `system` prompt, `tools`, or messages before a Claude API `thinking` block. It swaps in the matching pattern from "Change tools or instructions without failing the prefix check" and measures again after every replacement. Report then summarizes each cause, the change made for it, and the counts before and after. The subcommand belongs to the `claude-api` skill.